**Building a sector's company universe in the funding-digest skill**

The funding-digest skill, part of the partner-built S&P Global plugin in the anthropics/financial-services repository, produces a one-slide summary of recent funding rounds. Before it pulls any rounds, it assembles a company universe, meaning the list of companies to query, for each sector. The process has four steps.

Seeding comes first. Seed companies are drawn from domain knowledge with the help of `references/sector-seeds.md`. That file carries warnings and alias notes, because some well-known companies are subsidiaries, have been acquired, or resolve only under a specific legal name. For known alias mismatches it lists `company_id` values, which are used directly if the brand name fails.

The second step pre-validates all seeds with `get_info_from_identifiers` and sorts them into two buckets. Seeds that resolve with `status` "Operating" go forward to competitor expansion. Unresolved names and subsidiaries are retried with an alias or legal name from the seeds file, and subsidiaries are noted for context but kept out of funding queries.

Expansion is the third step, and it uses only the resolved, operating seeds:

```
get_competitors_from_identifiers(identifiers=[resolved_seeds], competitor_source="all")
```

Finally, the new competitors pass through `get_info_from_identifiers` and the same triage. They are filtered so that `simple_industry` matches the target sector, and any unresolved names or subsidiaries are dropped.

The target size is 15–40 resolved, operating companies per sector. A digest that covers several sectors might total 50–100+ companies.